**Q: We generate long reports with Claude, then fire a second request on the same prefix. Does generation time matter for the cache?**

It does. Time spent generating a response counts against the prompt cache lifetime, because the lifetime is measured from the start of the request that writes or reads the entry, not from the end of its response. On the default 5-minute cache, a report that takes 4 minutes to stream leaves little margin: the next request that reuses the same cached prefix must start within about 1 minute of that response completing. If your reports regularly run that long and the second request can't start promptly, the 1-hour cache duration is available at additional cost.